**A delegated admin tells me half of Organization settings is missing for him. Shouldn't those sections at least show as locked?**

What he sees is expected. In Claude Enterprise, a member in a custom role sees only the sections of Organization settings that their admin permissions cover. Sections they don't have access to are hidden entirely. A section the member has view access to does appear, but as read-only with its controls disabled. If he needs a missing section, his custom roles have to include a permission for that area. One special case is Analytics: members with Analytics access view it in Settings > Analytics, not in organization settings.